Some administrator-controlled changes reach Claude Code and take effect with no hook running. The list covers server-managed settings as they arrive or refresh, updates to macOS managed preferences, and updates to Windows registry policy. It also covers a WSL setup that uses `wslInheritsWindowsSettings`, where Claude Code finds an edited Windows-side managed settings file during its policy poll. None of these trigger `ConfigChange`, the hook event that otherwise fires when a configuration file changes during a session.